A malformed stock record from a warehouse tool slipped into Noura's Rust application unnoticed. She had expected her protocol library to check results against the shape each tool promises.

rmcp, the Rust crate for the Model Context Protocol (MCP), does not validate results. A tool may declare an `outputSchema`, and the MCP specification asks clients to validate `structuredContent` against it. The Rust client in the official MCP tutorial (version 2026-07-28) prepares for this on connecting. It loops over `rmcp_tools`, the server's tool list, and compiles one `jsonschema` validator per declared schema:

```rust
for tool in &rmcp_tools {
    let Some(schema) = &tool.output_schema else {
        continue;
    };
    let schema = Value::Object(schema.as_ref().clone());
    let validator = Validator::new(&schema).with_context(|| {
        format!("Failed to compile output schema of tool {}", tool.name)
    })?;
    self.output_schemas.insert(tool.name.to_string(), validator);
}
```

Tools without a schema are skipped. The validators sit in `output_schemas`, keyed by tool name, for checking successful results; error results are exempt.